`ANTHROPIC_API_KEY` takes precedence over `ANTHROPIC_AUTH_TOKEN`. If an environment defines both variables, the Anthropic SDK and the `ant` CLI send the API key. This matters for Claude Platform Admin API work such as managing workspace members, where you may intend to authenticate with an access token that has the `org:admin` scope. Put that token in `ANTHROPIC_AUTH_TOKEN`, and clear the key variable before running the script:

```bash
unset ANTHROPIC_API_KEY
```